**My script passes several tool names after `--allowedTools`, each as its own argument, and Claude Code won't start since I updated. What happened?**

Claude Code 2.1.333 changed how `--allowedTools` and `--tools` treat lists given as several values: on some of those lists, the launch now stops. The changelog says "some lists", so not every multi-value invocation is stopped, but its advice is to put the list in one value:

```bash
claude --allowedTools "Read,Edit,Write"
```

Here the three tool names travel as a single quoted, comma-separated value. The change covers `--tools` as well, so check your scripts for both flags and collapse any list that is spread over several values.